**`ANTHROPIC_CUSTOM_MODEL_OPTION_NAME` and `ANTHROPIC_CUSTOM_MODEL_OPTION_DESCRIPTION`**

`ANTHROPIC_CUSTOM_MODEL_OPTION_NAME` and `ANTHROPIC_CUSTOM_MODEL_OPTION_DESCRIPTION` supply the name and description of the custom entry that `ANTHROPIC_CUSTOM_MODEL_OPTION` adds to Claude Code's `/model` picker. Both are optional. With the name omitted, the entry shows the model's name if Claude Code recognizes the ID, and the model ID if it doesn't. With the description omitted, Claude Code uses `Custom model (<model-id>)`.